Three tickets reach a help-desk technician, Fatima, on the same morning, all from people who clicked **Code** in the Claude desktop app to open Claude Code and got stopped. One saw a request to upgrade, one was asked to sign in online, and one received a 403 error.

Each message has its own fix. The upgrade prompt means the person must subscribe to a paid plan first; the Code tab setup calls for Pro, Max, Ultra, Team, or Enterprise. The prompt to sign in online is resolved by completing that sign-in and then restarting the app. The 403 error points to authentication, so Fatima takes that user through the authentication troubleshooting steps for Claude Code Desktop.